**Telling thread, session and agent IDs apart**

Three different IDs appear in the example response for archiving a Managed Agents session thread (Claude API beta), and their first characters distinguish them. The thread's own `id` is `sthr_011CZkZVWa6oJjw1rgXZpnBt`. The `session_id`, naming the session that the thread belongs to, is `sesn_011CZkZAtmR3yMPDzynEDxu7`. The `agent.id` is `agent_011CZkYqphY8vELVzwCUpqiQ`. In this Archive Session Thread response, then, a session thread is prefixed `sthr_`, a session `sesn_` and an agent `agent_`.